A session that stalls with `tool 'repl' not owned by this runner` shows what happens when an agent uses a server-default toolset: it contains tools that the sandbox's worker does not own. The docker-memory demo in Anthropic's claude-quickstarts repository avoids the stall by matching the agent's tools to what `worker.py` serves inside the container, pinning them as `tools: [{type: agent_toolset_20260401}]`.